If a colleague with view-only access asks Claude to rewrite a paragraph in a shared document, the edit won't be made. Claude takes on the permissions of whoever makes the request and has no extra rights of its own beyond them. It also doesn't act unprompted: a request from a signed-in person is required before it works on the document. This is the permission model that governs Claude in Claude Docs.